The Compliance API is set up in two steps: enable it for your organization, then create a Compliance Access Key (with scoped permissions) or an Admin API key. Both key types can retrieve, filter, and paginate the shared Activity Feed, given the `read:compliance_activities` scope. Claude Platform on AWS and Claude Models on Google Cloud (Anthropic managed) organizations don't create these keys and use their platform's credentials.